When an approval gate in Claude Code must hold regardless of an engineer's own settings, the hook that implements it (a script run before Claude acts) goes in managed settings owned by the platform or IT admin. That placement doesn't remove the gate script's own weaknesses or the limits tied to how managed settings are delivered. When a hook is a team convention that individuals may opt out of, it goes in the project's `.claude/settings.json` in Git. Gates stored there can be turned off by an engineer, and `disableAllHooks` in local settings is one way to do it.